A grant writer notices that Claude opens some web pages right away but stops to ask permission for others, and she asks her help desk what the pattern is.

Her organization runs Claude Desktop on 3P (third-party deployments) and has opened all public pages to web fetch with this `allowedEgressHosts` entry:

```json
{"host": "*", "tools": ["WebFetch"]}
```

Under it, in tasks and chats, Claude asks first when three things are all true: she did not name the page, no search found it, and no page of the same site linked to it. The approval mode changes who decides. In Auto, a safety check judges the page, and in Skip all approvals no one is asked.

For sites she uses daily, the administrator can add the host as its own entry, because pages of a host named by another entry open without a question.